**Checking claims against sources with many agents**

Reports, marketing copy, and documentation all contain statements that can be tested against source material. One structure handles all of them in a Claude Code dynamic workflow, a script that orchestrates subagents: pull out the items, check them in parallel, have other agents dispute the findings, then assemble the outcome. Content migrations, triage queues, and judgment-based ranking of many things fit it too. The pattern is called fan-out plus adversarial verification.